When cell H15 shows #DIV/0 or a summary tab contains a #REF! error, the useful answer is where the problem originates and how to repair it. Asking "Trace why cell H15 is returning #DIV/0" or "Find the source of the #REF! error in the summary tab" puts that work on Claude for Excel, an add-in for Pro, Max, Team, and Enterprise plans that finds the root cause of calculation errors and proposes fixes. Audit-critical calculations still need verification.